**Is `agents_` a valid `secret_store.prefix` everywhere? I'm templating config for self-hosted Claude Managed Agents across several clouds.**

It is valid only for Google Cloud. The prefix starts the name of every secret that the server creates, and its last character has to suit the value of `secret_store.type`:

| `secret_store.type` | Prefix must end with |
| --- | --- |
| `gcp_secret_manager` | `-` or `_` |
| `azure_key_vault` | `-` |
| `aws_secrets_manager` | `/` |
| `hashicorp_vault` | `/` |

No single ending covers all four stores. Your template could use `agents-` for Google Cloud and Azure, and `agents/` for AWS and HashiCorp Vault. The prefix is required whenever a type is set, and its environment variable is `CMA_SECRET_STORE__PREFIX`.